**No message and no event do not confirm a complete Claude Desktop policy**

Part of an organization's Claude Desktop policy can be missing from Claude Code on a computer while everything looks fine: the Code session has no policy message, and no `desktop_local_policy_check_failed` event reaches the collector. The cause is the pass condition of the policy status check on the device (Claude Desktop 5.1231.0 or later). One applied value out of those Claude Desktop sent is enough for the check to succeed, whether or not the rest are applied.